**Q: Honestly, we have access to Claude now but nobody in our legal department knows what to use it for. How do we even find a starting point?**

Anthropic's guide "Claude for the legal industry" calls this the cold start problem, and its adoption roadmap suggests using Claude itself to solve it. The recommendation is to have Claude analyze your legal ticket requests. Point Claude at your inbox, your ticket queues and other work, and use that analysis to figure out what Claude might be able to assist your department with. In the roadmap, this step belongs to Phase 1, "Lay the foundation," and comes after access and connectors have been put in place.